**I noted that Anthropic repeated WideSearch three times per configuration, so I wrote down GDPval as three runs too. Correct?**

That needs fixing: GDPval got one attempt per task. Anthropic's measurement for "Optimizing for cost and intelligence" ran on August 2, 2026, and covered 210 tasks from the released gold set, each tried a single time. The 3 runs per configuration apply to the 200-problem WideSearch run of August 1 to 2, 2026.

GDPval is OpenAI's 2025 benchmark of knowledge-work deliverables graded against task rubrics. Add to your notes that a Claude model graded Anthropic's run, so its absolute scores may differ from published results.